An IT administrator at a design studio, Fatima, is asked who actually inspects the Model Context Protocol (MCP) servers that staff want to try. She had pictured a dedicated review team behind the official listing, checking each submission in depth.

The official MCP Registry, now in preview, is a community-supported project, and its capacity for active moderation is limited. For deeper moderation it largely depends on two other layers. Upstream are package registries like NPM, PyPI and Docker. Downstream are subregistries, such as the GitHub MCP Registry, which may apply their own moderation policies. The MCP Registry itself gives no moderation guarantees. Fatima's accurate answer is that in-depth checks come mostly from those upstream and downstream registries, so a listing in the official registry alone should not be read as evidence of close review.